Choosing how to change a setting from the TypeScript Agent SDK depends on where the value should live. A value meant to carry over to later sessions has to be written to the project's local settings file or the user settings file; `Query.updateSettings()` does that for one allowlisted key, starting with TypeScript SDK v0.3.257 (the release bundling Claude Code v2.1.257). A runtime change to the current session's flag settings layer goes through `Query.applyFlagSettings()`, which merges the values in and needs streaming input mode.

```typescript
// q is the Query object returned by query(), in streaming input mode
await q.applyFlagSettings({ effortLevel: "high" });
```